The number 120 is the largest integer a community skill author may use when stating how long a verification lasts, and the unit must be days, months or years. That rule governs `freshness_window` in legal-builder-hub, a plugin in Anthropic's claude-for-legal repository; zero and negative numbers do not qualify. For the verification date itself, only the ISO 8601 form `YYYY-MM-DD` is accepted, and a date that lies in the future counts as `unknown`. That date goes in `last_verified`.

```yaml
freshness_window: 12 months
last_verified: 2026-04-15
```